**What to author before evaluating a skill**

Check results, token and duration figures, and aggregate statistics are recorded while an Agent Skill is being evaluated, whether the agent, a script or the author does the recording. They end up in `grading.json`, `timing.json` and `benchmark.json` respectively. The test cases are different, since someone has to compose the prompts and expected outputs. That manual work centers on one main file in the skill directory, `evals/evals.json`.